**Where does my Developer API key go in C#?**

*Just got a key for the Claude API. First time using the Anthropic C# SDK. Which setting takes it?*

It belongs in `ApiKey`, a property of `AnthropicClient`, the SDK's client class. There are two ways to fill it. One is to set the `ANTHROPIC_API_KEY` environment variable and construct the client with `new()`. The other is to assign the key in code:

```csharp
using Anthropic;

AnthropicClient client = new() { ApiKey = "my-anthropic-api-key" };
```

`ApiKey` has no default value. One condition to check: if yours is a personal or service account key scoped to the organization, requests also need the workspace ID in the `anthropic-workspace-id` header.